**Verified (developer tier in the Claude plugin marketplace)**

Verified is a developer tier shown on plugin listings in the Claude marketplace. The marketplace defines it this way: "Verified plugins come from developers whose identity Anthropic has verified." The definition concerns who the developer is, and Anthropic is the party that did the verifying. Theme Examples, a plugin of animated backdrops for the Claude desktop app, is one listing that carries the Verified tier.